# Reading and scrubbing memory version history in Claude Managed Agents

A memory store gives a Claude Managed Agents agent information that lasts across sessions. Memory stores are in beta on every model that supports them. Each change to a memory in a store produces an immutable record called a memory version, with an ID of the form `memver_...`. Three operations work on these records: list, retrieve and redact.

**Listing** returns a store's history with the newest version first. The `memory_id` argument narrows the result to one memory. Every entry carries an `id` and an `operation`.

**Retrieving** fetches one version. The response holds the same fields as the list response and adds the full `content` body, so this is the call for reading what a memory said at that point.

In this Python SDK example, `client` is an API client, `store` is a memory store and `mem` is a memory with at least two versions:

```python
versions = client.beta.memory_stores.memory_versions.list(
    store.id,
    memory_id=mem.id,
)
for version in versions:
    print(f"{version.id}: {version.operation}")

version_id = versions.data[1].id

version = client.beta.memory_stores.memory_versions.retrieve(
    version_id,
    memory_store_id=store.id,
)
print(version.content)
```

Because of the newest-first order, index `1` selects the version just before the latest one.

**Redacting** scrubs the content from a historical version and keeps the audit trail of who did what and when. Its purpose is compliance work such as removing leaked secrets or PII, or fulfilling user deletion requests.

```python
client.beta.memory_stores.memory_versions.redact(
    version_id,
    memory_store_id=store.id,
)
```

The argument order differs between the calls: `list` takes the store ID first, while `retrieve` and `redact` take the version ID first and the store as `memory_store_id`.